The Claude API's "bound to a different conversation" 400 error, raised when a returned thinking block fails the prefix check, persists across retries of the same history. Repairing the code responsible for the edit doesn't rescue that conversation either, as long as the edit is still in its history. Two actions let it continue: setting `thinking.block_binding.prefix_mismatch_behavior` to `"drop_block"` together with the `thinking-binding-controls-2026-08-01` beta header, or stripping the named block and every `thinking` and `redacted_thinking` block after it.